**Five cases: who can use Claude for Teachers, and under which terms?**

Claude for Teachers is free through July 30, 2028 for verified educators working in US K-12 schools and districts. The cases below show where eligibility ends and which terms apply.

**A middle school librarian.** Eligible. The offering covers classroom teachers, instructional coaches, specialists, interventionists, librarians, counselors and other certificated staff. Signing up alone, the librarian verifies with a school email and accepts the K-12 terms personally.

**A counselor whose district has set up an organization.** Eligible. An authorized administrator created a free Claude Enterprise organization, and the counselor joins it through district single sign-on. The K-12 terms that the district accepted once for everyone, including the data processing agreement, govern the counselor's use of Claude within that organization.

**A 19-year-old student.** Not eligible, because Claude for Teachers is an educator-only offering. A student over 18 who uses Claude does so under Anthropic's Consumer Terms of Service.

**A teacher who wants logins for a whole class.** The teacher qualifies, but the class logins aren't available. Student accounts are not part of Claude for Teachers.

**A teacher planning a personal vacation.** This use falls outside the teacher's work as an educator, so the Consumer Terms of Service govern it instead of the K-12 terms.

The free period ends on the same date for both routes. An individual teacher and a school or district that sets up an organization for its staff each have free access through July 30, 2028.